It worked on Aiko's laptop. After she deployed to production, her service's check of the signatures on Zoom's event notifications began to fail, and she can't tell which part of the integration is at fault.

For a case like this, the Zoom plugin for Claude in `anthropics/knowledge-work-plugins` provides `/debug-zoom`. This slash workflow triages a broken Zoom integration and isolates the failing layer, which is the thing Aiko lacks: a place to look. The plugin's README uses this very problem as its example:

```text
/debug-zoom My Zoom webhook signature verification fails in production but not locally
```

She enters the command followed by a description of the symptom. The workflow is implemented as a skill at `skills/debug-zoom/SKILL.md`.